**When a `Bash` command rewrites a file and the formatter doesn't run**

A formatter wired to Claude Code's `PostToolUse` event with `"matcher": "Edit|Write"` fires after those two file-editing tools and no others, so a file rewritten by a `Bash` command is left as it is. If a particular file should be reformatted no matter how the change arrives, attach the formatting command to a different hook event: `FileChanged`.